Maria teaches secondary-school chemistry and has spent a year planning lessons with Claude on the Free plan. She wants her own copy of everything before the summer, including the lab handouts she uploaded as PDFs and the voice recordings she shared while rehearsing explanations.

A Claude data export covers most of that. Exports are open to individual users on the Free, Pro, Max, and Ultra plans, so her plan qualifies. The export contains her conversation data and the user data for her account. It also contains any voice recordings she has shared with Anthropic.

The handouts are the exception. A Claude data export doesn't include the original files a user uploaded, so Maria won't find her PDFs in it and needs to rely on the copies she keeps herself.